# Questions and answers on Claude Code authentication warnings

**What does an elapsed-time notice in the prompt bar mean?**
It refers to `apiKeyHelper`, the setting that has Claude Code run a custom shell script to obtain an API key. The warning notice shows up once the script has taken longer than 10 seconds to return a key. If it appears regularly, see whether the script can be made faster.

**Why do requests fail with `Your apiKeyHelper script is failing`?**
The script exited with an error, timed out, or printed nothing. In any of those cases requests fail with this message within three attempts.

**Why did `claude -p` print `Warning: this sign-in`?**
A stored claude.ai login ends somewhere between two dates. When the later one is under 10 days away, a `claude -p` run with text output writes this warning to stderr. Sign in again in the browser before the earlier date, with `/login` or `claude auth login`.

**Where are those two dates shown?**
Run `claude auth status --text` in the shell. From v2.1.318 on, a line starting with `Sign-in` gives the range, unless a different credential is in use or no date is known. The wording `any day now` or `may have ended` means you should sign in now.

**Will using Claude Code more often push the dates back?**
No, usage doesn't extend the login.

**Why was a session refused after switching providers?**
On a managed machine with Claude Code v2.1.285 or later, the managed setting `allowedProviders` lists the permitted services. With `["anthropic", "bedrock"]`, a running session that switches to another provider is refused on its next request, and one set up for another provider is refused at startup.